**Q: Say a crawler or an IDE only knows my domain name. How is it supposed to find the MCP servers I offer, and why that approach?**

Publish an AI Catalog, a protocol-agnostic listing whose entries can link to or embed MCP Server Cards (static descriptions of remote servers). For automated domain-level discovery, SEP-2127 (Final, created 2026-01-21) says the catalog can be published at:

```
/.well-known/ai-catalog.json
```

The `.well-known` URI pattern is an established IETF standard, RFC 8615, that many protocols use for service discovery, including OAuth 2.0 Authorization Server Metadata (RFC 8414). SEP-2127 gives four reasons for choosing it. The location is predictable and standardized, it requires no prior knowledge of server configuration, it works with standard HTTP infrastructure such as caches, CDNs and load balancers, and developers who work with web services already know it.